# Design note: error handling for Delete Bundle Credential

This note covers a client that calls `DELETE /v1/organizations/claude_tag/bundles/{bundle_id}/credentials/{credential_id}`, the beta endpoint in the Claude API's organization Claude Tag API that deletes a Bundle credential.

**Branch on the error code.** The endpoint has nine specific error codes spread across three HTTP statuses, and each arrives as the value of `error.details.error_code` in the response body. A client that looks only at the status cannot separate the three codes under 400 or the five under 403.

| HTTP status | `error.details.error_code` |
|---|---|
| 400 | `bundle_attachment_not_supported` |
| 400 | `bundle_on_call` |
| 400 | `credential_read_only` |
| 403 | `api_key_scope_missing` |
| 403 | `claude_tag_credentials_not_enabled` |
| 403 | `claude_tag_writes_not_enabled` |
| 403 | `compliance_configuration_restricted` |
| 403 | `organization_level_scoped_api_key_required` |
| 409 | `slack_channel_set_up_settings_conflict` |

Status 409 is the only one with a single endpoint-specific code, `slack_channel_set_up_settings_conflict`.

**Keep a fallback.** The table is not the complete set of failures, since this method, like any other, can also return the Claude API's general HTTP errors. The client therefore matches the nine known codes first and passes anything else to a generic handler that records the status and the body.

**Log the exact string.** Recording the full code, such as `organization_level_scoped_api_key_required` or `api_key_scope_missing`, lets an operator distinguish two 403 responses that both mention the API key.